**Claude Mythos 5.2 prefix check: error status and test target**

The prefix check fails when code changes `system`, `tools`, or earlier messages mid-conversation and then sends thinking blocks back. Claude Mythos 5.2 responds to that failure with a 400 error. For Amazon Bedrock users coming from Claude Mythos 5.1, the error is a breaking change. Code that makes such changes between requests needs the prefix check test run against `claude-mythos-5-2`, with every `prefix_binding_mismatch` entry fixed.